A developer at an online retailer is adding a dropdown to an internal Claude usage dashboard so that viewers can choose how coarse or fine the time axis is. He needs to know which widths to offer.

The Claude platform's beta organization Analytics API defines them in the `BetaAnalyticsTimeBucketWidth` type, where a time bucket is the slice of time into which data is grouped. The type has three values:

```
BetaAnalyticsTimeBucketWidth = "1d" or "1h" or "1m"
```

His dropdown therefore gets three entries, `"1d"`, `"1h"` and `"1m"`, written in lowercase exactly as shown. The type lists no other width, so he leaves out options such as a weekly or fifteen-minute bucket when mapping the dropdown to this type.